**Email thread: the monthly spend review for a Claude-powered help desk**

**From Dana (finance):** Our Messages API usage includes reasoning on simple requests such as order-status questions. Can we remove it?

**From Marcus (engineering):** That reasoning is thinking, the work Claude does on a problem before it answers. It is on by default in the Messages API. Paying for more of it than routine requests need is one of two quality and cost signals for adjusting it. The other is the reverse, shallow answers to hard questions, so I want to check our difficult tickets before cutting anything.

We have two levers. Lowering effort, the setting for how readily and deeply Claude thinks, reduces it. Sending `thinking: {"type": "disabled"}` turns it off, but only on models that accept that value, so I need to confirm ours does. If we ever move to a model where thinking starts out off, setting `thinking` is what turns it on.

**From Dana:** Could we shrink `max_tokens` instead?

**From Marcus:** Thinking and the answer both count toward that one limit, so it must leave room for the two together. Anthropic's example for `claude-opus-5-6` uses `max_tokens=16000`.

**From Dana:** What about the billing-dispute queue? Agents like those answers but call them slow.

**From Marcus:** That queue shows only answers, and their quality and cost are fine, so it keeps the default: Claude thinks when a request calls for it, and the thinking text is left out. Getting the same response written sooner is the job of fast mode, which I'll look at separately.